Every morning a freelance web developer opens Claude Code and types `/remote-control` before anything else. On the days he forgets, the session isn't connected when he wants it.

The Boolean setting `remoteControlAtStartup` removes that step. With `true`, Claude Code connects Remote Control automatically as each interactive session starts. With `false`, it waits for the `/remote-control` command. If the key is unset, which is its default state, the auto-connect default for Remote Control applies.

He can add it to his user settings, `~/.claude/settings.json`:

```json
{
  "remoteControlAtStartup": true
}
```

The same option appears in `/config` under the label **Enable Remote Control for all sessions**. Whether `true` takes effect depends on where the key is set: Claude Code ignores a `true` that comes from project or local settings, so his user settings file is the suitable place.